**Does `cd` in a backgrounded command change Claude Code's working directory?**

*Q: Claude ran `cd frontend && npm run dev` in the background. Are later commands now running inside `frontend`?*

They aren't. When a command containing `cd`, `pushd`, `popd`, or `chdir` keeps running in the background, Claude Code leaves the session's working directory where it was. Commands that come afterward start from the same directory as before, and the backgrounded command's directory change doesn't carry over.

Claude Code states this in the tool result so that Claude knows where it stands:

```
Session cwd remains <dir>; directory changes made by the backgrounded command do not apply to subsequent commands.
```